**Four misconceptions about `cache_control` on message threads**

Developers new to message threads, the Claude Messages API beta behind the `message-threads-2026-08-12` header, often carry these assumptions. In a thread, a create request sends everything and continue requests send only new messages with the previous response `id`.

**"The server has my conversation, so it must be cached."** It isn't cached for you. Prompt caching follows the same rules as on a request without `thread`, and you pick the breakpoints.

**"I can set the top-level `cache_control` on turn one and forget it."** It is a fixed field: every request of the thread needs the same value, for example `{"type": "ephemeral"}`, and a different value returns a 400 error with `thread_fingerprint_mismatch`. The API attaches it to the last block in each request's `messages` that can be cached, which lets a turn read prior history from the cache and add itself.

**"One breakpoint at the end of my first message covers the thread."** A breakpoint on the last block of `messages` writes the cache on the request that carries it. To cache each new turn, every request needs a breakpoint. A request with none might still read part of the conversation from the cache.

**"A long thread will run out of breakpoints."** The cap is 4 per request, and breakpoints on earlier stored messages are excluded. What counts is the top-level `cache_control` (one), the breakpoints on the create request's `system` and `tools` (counted again on each continue request), and those in the new messages. With one on `tools`, one on `system` and the top-level field, a continue request has room for one more. A fifth returns a 400 error with the code `thread_unsupported_request`.